**Outcomes in Claude Managed Agents: beta? Since when? New header?**

Outcomes reached beta on May 6, 2026, on the same day as multiagent orchestration. Neither came with a header of its own. Both were released under the standard Managed Agents beta header:

```
managed-agents-2026-04-01
```

That was the header required on all endpoints when Claude Managed Agents, Anthropic's fully managed harness for running Claude as an autonomous agent, launched in beta on April 8, 2026. An integration that was already calling Managed Agents was therefore already sending the header that these two betas used.